**Q: ServiceNow stays our system of record. Where does that leave the specs and plans Claude writes?**

They become working copies. Claude Academy's AI-native SDLC playbook describes a configuration in which the legacy system is the truth: Jira, ServiceNow or the requirements tool holds the authoritative record, and Markdown artifacts such as `spec.md` and `plan.md` are secondary to it. At the start of a session, Claude reads the record. It then writes the outcome back through a Model Context Protocol (MCP) connector, and that write-back happens in the same session that produced the spec or the plan.